Months ago Henrik, an administrator at an engineering consultancy, stopped Claude Desktop from asking the model provider behind his LLM gateway to review actions. His gateway now passes the Auto mode test, and he wants to undo that change before Claude Code's built-in safety check ends on February 16, 2027.

The setting is **Server-side Auto mode checks**, which makes sessions ask the provider to review Claude's actions in Auto mode. Henrik sets `inferenceGatewayAutoModeServerChecks` to `true` in every place where he earlier set it to `false`. Users then quit Claude Desktop, reopen it, and start new sessions.

One caution applies to any organization that switched the setting off to keep session details from its provider. The review sends those details, such as folder paths and a user name, to both the gateway and the provider, which should be weighed before re-enabling it.